Ingrid runs observability for a logistics company and limits how long any OpenTelemetry attribute value may be. She wonders whether long content from Claude Code will be chopped so that the marker showing it was shortened disappears too.

Claude Code v2.1.214 or later accounts for this. It caps content-bearing telemetry attributes at the smaller of `OTEL_ATTRIBUTE_VALUE_LENGTH_LIMIT`, the standard OpenTelemetry SDK limit, and `CLAUDE_CODE_OTEL_CONTENT_MAX_LENGTH`. The truncation marker therefore stays within the SDK limit.

```bash
export OTEL_ATTRIBUTE_VALUE_LENGTH_LIMIT="4000"
export CLAUDE_CODE_OTEL_CONTENT_MAX_LENGTH="10000"
claude
```

With these values the cap is 4000. Claude Code reads `OTEL_LOGRECORD_ATTRIBUTE_VALUE_LENGTH_LIMIT` and `OTEL_SPAN_ATTRIBUTE_VALUE_LENGTH_LIMIT` the same way, and the smallest set value applies to all signals. If Ingrid also set the span variant to 2000, content in log records would be capped at 2000 as well.